**`.claude-sandbox-quarantine` symlinks in `.git`**

A name of this form in a repository's `.git` folder marks a symlink that Claude Desktop's Code set aside:

```
.<name>.claude-sandbox-quarantine-<id>
```

Version v6.6395.0 (2026-11-17) changed sandboxed shell commands so that, after each one, a symlink that appeared in `.git` during the session is renamed to that pattern. It is deleted instead if the disk is full or the name is too long. To keep the symlink, rename it back once no session uses the repository.